Car dealerships buy a Claude-powered website chat from a vendor that runs on Amazon Bedrock. Its developer has sketched two Anthropic workspaces, one for a dealer whose retained chats go to its own storage and one for everybody else, copying the layout from guidance written for Claude Platform.

On Amazon Bedrock that layout translates differently. The feature is Enterprise Frontier Safeguards (EFS), which keeps retained prompts and responses in storage the customer controls. Where Claude Platform guidance speaks of a workspace with EFS on, use the end customer's Bedrock project, which lives in the vendor's AWS account and is linked to a user profile that identifies the dealer to Anthropic. Where it speaks of a workspace without EFS, send requests with no project at all.

One caution follows: a request that names no project can be served without EFS and with no error, so the EFS dealer's traffic must always name its project and linked profile.